A plant HR manager is closing one production line and preparing to ask about letting a long-serving machinist go. What should he gather first?

Step 1 of the termination-review skill, in the employment-legal plugin from Anthropic's anthropics/claude-for-legal repository, collects these basic facts:

- the employee's name, or role if staying abstract
- the jurisdiction where the employee works
- the reason: performance, misconduct, RIF (reduction in force) or position elimination
- how long the person has been employed
- age
- whether other employees are being terminated in the same decisional unit or program
- the planned termination date

Two items come with stated reasons. Age is relevant to release requirements under older-worker protections. The question about others in the same decisional unit or program is relevant to group-termination release rules, so the manager should mention anyone else losing a job on that line.